Every Monday an analyst at a grain trading firm boils a stack of long market reports down to a single page. He would like software to draft it, but some reports are very long, there are many of them, and he is unsure how to judge a draft.

"Summarization with Claude", a guide in the `capabilities` directory of the Claude Cookbooks (anthropics/claude-cookbooks on GitHub), explores Claude's ability to summarize and synthesize information from multiple sources. It covers a variety of techniques, including multi-shot, domain-based, and chunking methods, where chunking means splitting a document into smaller pieces. It also gives strategies for handling long-form content and multiple documents, which are his first two worries.

His third worry, judging quality, is covered too. The guide explores evaluating summaries, which the Capabilities README says "can be a balance of art, subjectivity, and the right approach!"